After Callum, an endpoint administrator, began delivering Claude Desktop on 3P settings from a bootstrap server, employees reported that their cloud settings took effect only once they approved them. He wants to know why.

Several managed-configuration keys are marked consent-required, among them `inferenceBedrockSsoRoleName`, `inferenceBedrockProfile`, `inferenceBedrockAwsDir`, `inferenceBedrockAwsCliPath`, `inferenceAnthropicAwsWorkspaceId` and `inferenceVertexProjectId`. A value that a bootstrap server delivers for one of these applies only after the user approves it, unless machine-scoped device management set that server's address. The `trustBootstrapDelivery` key overrides that default.

To remove the approval step, Callum can set the bootstrap server's address through machine-scoped device management. He can also put the values in an MDM profile, the local configuration file or the Enterprise Admin Console, where they need no approval.